**Q: Any public data on how often modern de novo minibinders express?**

The thresholds reference of Anthropic's binder-gauntlet skill points to round 2 of the Adaptyv EGFR competition, which it calls the one large public test. Expression there was high: 378 of 400 designs expressed. That result came after designers had added an expression proxy, so it describes designs made with that step included. Adaptyv's blog posts on the competition are cited for the result, and they recommended SolubleMPNN as a final check.